An orchestra's two-person IT team wants to preview an update to Claude's link with the sheet-music catalog before anything reaches Kubernetes. For an MCP tunnel in Claude Enterprise installed with Helm, that preview is part of the upgrade. From the directory holding `values.yaml`, they render the chart with the version and digest they verified:

```bash
helm template mcp-tunnel \
  oci://us-docker.pkg.dev/anthropic-public-registry/charts/tunnel:<chart-version>@<chart-digest> \
  -n mcp-tunnel \
  -f values.yaml > rendered.yaml
```

They continue only if every `image` in `rendered.yaml` carries a digest verified or built for this release.

One hazard deserves a check first. Chart 3 must never be deployed over a research preview install of chart 2. With Argo CD or applied `helm template` output, nothing stops chart 3 from replacing that install, so the team confirms which version the named install runs before going further.